Employees without a technical background already know their own domains: their workflows, where the friction lies and exactly what an output must contain. With Claude Code they can resolve recurring technical problems on their own. That argument, along with four practices for such builders (beginning with small repetitive steps, following curiosity, describing problems to Claude as one would to a colleague, and reusing existing resources), appears in Anthropic's January 2026 article about growth marketer Austin Lau and the ad workflows he built.